Whether to send Claude another request or finish is decided by one value in each Messages API response. Seeing `tool_use`, your code sends a further request with the tool's result; seeing `end_turn`, it leaves the loop. Other values exist as well. The field holding this value is `stop_reason`, shown here ending a loop:

```json
"stop_reason": "end_turn"
```